**We prototyped a research assistant on Claude Mythos 5.1 with compaction, and procurement now wants it on Claude Platform on AWS. Does the setup carry over?**

Not with that model. Compaction and preserved thinking, where the API summarizes older turns and thinking blocks in the kept turns can stay valid, does not list either Claude Mythos model on Claude Platform on AWS. The feature is in beta there through the Messages API for seven models: Claude Fable 5.2, Claude Fable 5.1, Claude Opus 5.6, Claude Opus 5.5, Claude Sonnet 5.6, Claude Sonnet 5.5 and Claude Haiku 5.5. Choose one of those for the assistant and keep sending the required `compact-2026-09-04` beta header.